**Q: What subject line and note does job-post-builder put on the DocuSign envelope for an offer letter?**

The job-post-builder skill in Anthropic's Small Business plugin gives Claude a fixed pattern for the envelope's subject line:

```
Offer of Employment — [Role Title] at [Company Name]
```

The bracketed parts stand for the job's title and the hiring company's name. For the message, the skill asks for a warm two-line note that addresses the candidate by first name. It should say that the company is pleased to extend the offer, ask the candidate to review and sign when they can, and tell them that questions are welcome.